**Q: Claude gave me a partial answer. I assume the fix is to throw it away and ask the same question fresh?**

Keep the partial answer, because it belongs in your follow-up. When a response from Claude is too brief or only partly complete and you want Claude to pick up where it left off, Anthropic recommends giving Claude two things as you write your next prompt: the previous prompt, which is the message you originally sent, and the response Claude returned to it. Say you asked for a ten-step plan and received six steps. Your next message would include the original request along with those six steps, so that Claude can carry on from there.